**Q: Can I tune idle behavior for self-hosted Claude Managed Agents on Docker Compose? I'd like files kept for a month, and I'm also curious what decides when a sandbox shuts down after a turn.**

Two variables in `.env` control these separately.

`CMA_SANDBOX_WORKSPACE_KEEP` sets how long an idle session keeps its `/workspace` volume. The value is in days or hours, such as `30d` or `12h`. For roughly a month, use this line:

```bash
CMA_SANDBOX_WORKSPACE_KEEP=30d
```

`CMA_SANDBOX_MAX_IDLE` sets how long a sandbox keeps running after a turn, and its default is 1 minute. The first variable is the one that governs your files. A sandbox that stops for idleness leaves the volume in place, and the session's next sandbox finds the same files.